A dental-supply distributor lets Claude reach its order system through a stack that Argo CD deploys. The engineer there assumed that the certificate preparation was a one-time install step, and she is writing the runbook on that assumption.

The runbook needs a correction. For MCP tunnels in Claude Enterprise, the deployed tunnel stack includes a setup component, which stores the stack's certificates in a Kubernetes Secret. Argo CD runs that component at each full sync, not only at the first one. There are two exceptions. The component stays out of the sync when the chart value `setup.skip` is `true`, and it also stays out when you use your own server certificate. The distributor meets neither condition, so her runbook should say that every full sync includes a setup run.